**Which output types can a tool hand back to Claude?**

The answer depends on the tool. A custom client tool on the Claude API can return a bare string like `"15 degrees"`, or a list mixing text, images, documents and search results through the block types `text`, `image`, `document` and `search_result`. Members of the computer use and browser use toolsets are restricted to `text` and `image`, with browser use allowed one `browser_state` block on top. In every case the output is placed in the `content` field of the `tool_result` block.